**Q: Someone mentioned CLUE at Anthropic. That's another security dashboard, right?**

It isn't a dashboard. CLUE stands for Claude Looks Up Evidence, and it is a detection and response platform that Jackie Bow's Detection Platform Engineering team at Anthropic built over several months. Rather than adding another dashboard to the security stack, the team gave CLUE a natural language interface powered by Claude. It connects directly to Anthropic's internal systems via tool use, which means Claude calls tools that reach those systems to gather evidence. The platform includes CLUE Triage, which does first-pass triage of incoming alerts, and CLUE Investigate, which lets analysts query security-critical logs in natural language.